The Leadfeeder plugin, listed on the Claude marketplace, is meant to turn the companies visiting a user's website into sales pipeline without the user leaving Claude. With it installed, a user can ask Claude to identify high-intent accounts, research buyers, find the right contacts, personalise outreach and add companies to lists. The listing sums up the aim as "Turn website visitor signals into pipeline."